A marketing coordinator at an advisory firm has just finished a redesigned layout for the quarterly client document. The quarter closed yesterday, and he would like the new version to go out to clients this week.

One step comes first, according to the client-report skill in Anthropic's anthropics/financial-services repository. Its last important note reads: "Review for compliance approval before first distribution of a new template". The condition is specific: it applies to a new report template, and the review happens before that template is distributed for the first time. The coordinator's redesign fits that description, so it goes to compliance before any client receives it.

The repository's README also says that every output is staged for human sign-off, and that users are responsible for verifying outputs and for compliance with the laws and regulations that apply to their firm.